Imagine an app that stores only the text of Claude's thinking, then reconstructs the thinking block from that text for its next Claude API call. The rebuilt block has lost its signature. Since thinking blocks can't be authored by hand, the fix is to return the original block from the response. Until then the API rejects the request with a 400 `invalid_request_error`:

```text
messages.{i}.content.{j}.thinking.signature: Field required
```